`BetaAnalyticsConnectorOfficeMetrics` is an object type in the Claude platform's beta organization Analytics API. It holds Office Agent activity metrics for a single connector on a given day, broken out by Office product. A companion type, `BetaAnalyticsConnectorOfficeProductMetrics`, is narrower in scope: it holds the same kind of Office Agent metrics for one connector and one day, but within just one Office product.

```
BetaAnalyticsConnectorOfficeMetrics object
BetaAnalyticsConnectorOfficeProductMetrics object
```